Clearing every automated finding in the developer portal doesn't satisfy all the requirements for a listing in the Claude plugin directory. Validation and the scan after submission are automated, and the plugin pre-submission checklist deals with those checks alone. A separate set of rules applies to each plugin in the directory as well. That set of rules is the Anthropic Software Directory Policy, published at https://support.claude.com/en/articles/13145358-anthropic-software-directory-policy.